An IT administrator at an architecture firm has inherited a script that writes a log line each time someone is taken out of the firm's organization. She notices that the response shows the same identifier under two names, and that the script reads the shorter one.

Both names come from the Claude API's Remove User endpoint, `DELETE /v1/organizations/users/{user_id}`. In its response, `id` holds the ID of the User, but that field is deprecated. The field to use is `user_id`. Since `id` always has the same value as `user_id`, switching changes nothing in what she logs:

```json
{
  "id": "user_01WxYzAbCdEfGhJkMnPqRsTu",
  "type": "user_deleted",
  "user_id": "user_01WxYzAbCdEfGhJkMnPqRsTu"
}
```

She edits the script to read `user_id` and stops relying on `id`.